**Upload 924x1307 and keep the full scan for later**

An app holding a 1075x1520 scan for a standard-tier Claude model (any model other than Claude 4.7 and later) can shrink it to 924x1307 itself before the Claude API request. Boxes in the reply then fit that copy with no arithmetic. To highlight the full scan, the app still multiplies x by 1075/924 and y by 1520/1307. Compared with sending the large file and converting whatever comes back, this approach is the more dependable one. It is known as resizing before sending.